**Avoiding a duplicate saved reply after a refusal (Go, Java, PHP)**

A service that saves each finished reply after streaming could store the same text twice on a Claude message thread (beta header `message-threads-2026-08-12`). That happens when a turn is refused: the helper's accessor returns the previous turn's response again, or nothing on a first turn. Check the stream's events for the refusal before saving. This applies in PHP, where `$thread->sendStream(...)` pairs with `$thread->lastMessage()`; in Java, with `thread.sendStreaming(...)` and `thread.lastMessage()`; and in Go, with `thread.SendStreaming(ctx, params)` and `thread.LastMessage()`.